Looping over Claude API models in C# takes two steps: awaiting the list call, then iterating the result. Merging them into one `await foreach` fails to compile with the Anthropic C# SDK.

```csharp
// Does not compile:
// await foreach (var m in client.Models.List()) { }

// Compiles:
var page = await client.Models.List();
foreach (var m in page.Items) { Console.WriteLine(m); }
```

The cause is the return type. What `client.Models.List()` hands back is a `Task<ModelListPage>`, and a task of that kind cannot be enumerated asynchronously by itself.